A product manager at a furniture retailer needs a rough page layout for a new checkout flow by the afternoon, along with a short presentation to walk her director through it. She wants a first draft she can adjust herself.

Her company runs Claude Desktop on third-party (3P), where Design and Slides are generally available. With these features she can ask Claude for a design, such as a wireframe, or for a slide deck. What Claude returns arrives as an artifact, and she can edit it right there in the artifact. For her afternoon, that means requesting the wireframe for the checkout page, requesting the deck, and then making her own changes to each in place. Both features have to be turned on by an admin for her organization before she can use them.